Upload and Allowlist, two Claude desktop extension controls on Team and Enterprise plans, combine to limit members to installing the company's own extension. The administrator uploads the extension, adds it to the allowlist, and then turns the allowlist on. Members install it from the directory in Claude Desktop. An example is a company-built extension, a local MCP server packaged as an `.mcpb` file, that looks up orders in an internal database.